# Pre-Flight Runbook: Applying Terraform to Claude Managed Agents on Amazon Bedrock

Run these checks before a plan or apply that targets Claude Managed Agents on Amazon Bedrock with the `anthropics/anthropic` provider, which is in beta.

**Check 1: the target.** The provider's `platform` argument chooses the cloud, and this one is `"bedrock"`. The value `"aws"` means a different product, Claude Platform on AWS, and `"google_cloud"` means Claude Models on Google Cloud (Anthropic managed).

**Check 2: the provider block.** It names the region and the AWS account, and it has no `organization_id`.

```hcl
variable "aws_region" {
  type = string
}

variable "aws_account_id" {
  type = string
}

provider "anthropic" {
  platform       = "bedrock"
  aws_region     = var.aws_region
  aws_account_id = var.aws_account_id
}
```

**Check 3: the shell.** A set `AWS_BEARER_TOKEN_BEDROCK` makes the provider stop. Clear it in the session or job that runs Terraform:

```bash
unset AWS_BEARER_TOKEN_BEDROCK
```

**Check 4: the identity.** Terraform has to run as an IAM role. If the current AWS credentials belong to an IAM user, switch to a role before continuing.

**Check 5: the types.** Confirm that the configuration uses the provider's Amazon Bedrock types and nothing else.

**Check 6: the model.** Look at each agent's model. On Amazon Bedrock the value is an inference profile ID, of which `us.anthropic.claude-sonnet-5-5` is an example.